**Standard data retention** is the option that reveals the **Encryption key** setting for a Claude Platform organization with legacy zero data retention (Legacy ZDR). On the Claude Console's Data retention page, select the workspace first and this option second, then choose your customer-managed encryption key (CMEK) and click **Save**. These organizations have one more action after saving: clicking **Accept** on the data retention terms. Attaching the key can't be undone, and Anthropic can't recover the data it protects if the key is deleted.